When someone wants to remove their Claude Console account, the step available is one that reaches every member of the organization, not only the person taking it. That step is organization deletion, and it belongs to the Console Admin role. The Admin finds it in Console settings, and using it deletes the Claude Console organization as a whole.